A runbook copied from a friend's company says, "After approval, link the staff organization yourself." The developer holding it works at a car-rental firm on Claude Platform on AWS, with a renter-facing organization and a separate one for an internal damage-report assistant.

The friend's steps describe Claude Platform, and this platform differs. On Claude Platform on AWS, and likewise on Claude Models on Google Cloud (Anthropic managed), a company that serves customers from a separate organization applies for Enterprise Frontier Safeguards (EFS, in beta) from that customer-serving organization. To use EFS in the internal organization, the company contacts its account team instead of opening the Verification Portal, Anthropic's application site, from there. The runbook should read: submit from the renter-facing organization, then ask the account team about the damage-report assistant's organization.